Before asking for more capacity on Claude Platform on AWS, the maintainer of a board-game rules assistant gathers his numbers. Each request reuses a long cached rulebook, and one of his two models is far busier than the other.

The **Request higher limits** form in the Claude Console wants these values, and rough estimates suffice:

- **Which models?** The models needing higher limits.
- **Peak tokens per minute.** Peak **Input** and **Output**, never daily totals, applied to every chosen model. He omits the rulebook tokens read from the cache from **Input**, since for most models they don't count toward input-token limits.
- **What are you building, and why do you need higher limits?** His use case and reason. The busier model's different numbers go here, as would a need for a higher tier or spend cap.
- **Expected monthly spend.** A whole number of US dollars.
- **Contact email.** One address.